**How does a session know which agent and which environment to use?** First week with Claude Managed Agents in C#. I've made both objects already, but I can't see where they get connected.

The session connects them. When you call `client.Beta.Sessions.Create`, you pass the ID of the agent you created earlier as `Agent` and the ID of the environment as `EnvironmentID`. Import `Anthropic.Models.Beta.Sessions` for the session types:

```csharp
using Anthropic.Models.Beta.Sessions;

var session = await client.Beta.Sessions.Create(new()
{
    Agent = agent.ID,
    EnvironmentID = environment.ID,
});
```

Note that the property is named `Agent`, while the environment's property ends in `ID`. Managed Agents is in beta, and methods under `client.Beta` add the beta header for you. IDs stored from an earlier setup step work in place of `agent.ID` and `environment.ID`.